**`400` errors after a gateway edits Claude Code requests**

Three habits of an LLM gateway lead to `400` errors for Claude Code users: dropping a beta header while letting the body through, handing an Anthropic-format body to an upstream whose schema differs, and rewriting or redacting the body during content inspection. Gateways that scan content should therefore read requests and leave them unchanged. The shared cause is Claude Code's header and body pairing, under which a capability that introduces request body fields is matched with a beta header and the two must arrive together.